An operations manager at a regional gym chain has been asked to list what a marketing add-on for Claude contains before the team adopts it. He needs the names of the parts and a short note on each.

The Marketing plugin for Claude includes eight skills, each devoted to a kind of marketing task:

- brand-review checks content against brand voice, style guide and messaging pillars.
- campaign-plan generates a full campaign brief.
- competitive-brief researches competitors and compares positioning and messaging.
- content-creation drafts marketing content across channels.
- draft-content drafts content with channel-specific formatting and SEO (search engine optimization) recommendations.
- email-sequence designs and drafts multi-email sequences.
- performance-report builds a marketing performance report.
- seo-audit runs a comprehensive SEO audit.

His list therefore has eight entries. Two of them, content-creation and draft-content, both deal with drafting marketing content.